**Q: What is IPE, and when do I test it?**

IPE stands for Information Produced by the Entity. In the audit-support skill of Anthropic's finance plugin, it comes up when testing IT-dependent manual controls, which are manual controls that rely on system-generated information, such as management review of a system-generated exception report. The skill calls for two tests. One covers the manual control itself: the review, the approval and the follow-up on exceptions. The other covers the completeness and accuracy of the underlying report or data, which is the IPE. Testing IPE confirms that the data the reviewer relied on was complete and accurate.